**`client.beta.environments.work.worker(...)`**

`client.beta.environments.work.worker(...)` in the Anthropic Python SDK composes the whole self-hosted worker loop: poll, set up the workdir and download the session agent's skills, run the tools while heartbeating the work-item lease, force-stop on exit, and loop. Its long-lived form, `.run()`, is for your own poller process:

```python
import asyncio, os
from anthropic import AsyncAnthropic

environment_key = os.environ["ANTHROPIC_ENVIRONMENT_KEY"]

async def main() -> None:
    async with AsyncAnthropic(auth_token=environment_key) as client:
        await client.beta.environments.work.worker(
            environment_id=os.environ["ANTHROPIC_ENVIRONMENT_ID"],
            environment_key=environment_key,
            workdir="/workspace",
        ).run()

asyncio.run(main())
```

The per-item form, `.handle_item()`, reads the `ANTHROPIC_*` env vars and services the one work item that something else already claimed.